An engineer on a travel booking site is drawing up a written inventory of what each vendor learns from a request. The itinerary generator reaches Claude through Microsoft Foundry, and she has guessed that Anthropic can't tell which Azure customer a request came from, since the traffic goes by way of Microsoft.

That guess needs correcting. On each call to Claude through Microsoft Foundry, Anthropic receives identifiers for the caller's Azure account, and Microsoft is the party that passes them along. The identifiers include three things: the tenant, the subscription, and the Foundry resource that the call went to.

Her inventory entry for Anthropic should therefore name the Azure tenant, the Azure subscription and the specific Foundry resource as account details that Anthropic receives every time the itinerary generator calls Claude.